# Team Working Agreement: Four Rules for Changing Claude API Spend

These rules apply to anyone on the team who proposes a cost change to a service built on the Claude API.

**Rule 1. Look up prices on the day of the calculation.** A savings ceiling, meaning the most that a lever could save, rests on pricing multipliers such as the prompt cache write rates and the batch discount. Any quoted value reflects the moment at which it was written. The author confirms each one on the Pricing page before the ceiling is computed.

**Rule 2. Bring a design with every caching change.** Reviewers send back `cache_control` markers that were placed by instinct. The author shows how inputs were sorted by stability, how the layout honors the prefix-match invariant (for instance, no dynamic content above a breakpoint), which breakpoint pattern was followed, and which known anti-patterns were ruled out.

**Rule 3. Treat measurement as spend.** A baseline run exercises the model, and so does the validation pass for each lever. All of them appear on the API bill. Two forms of approval are acceptable:

- Run by run, where each run receives explicit approval in advance with its expected cost stated.
- Once, where a single measurement budget is approved and covers every planned run.

**Rule 4. Name the quality cost of a tradeoff.** Budgets, effort, model choice and multi-model architectures reduce spend by giving up some capability. A proposal that uses one of them presents the measured loss in quality next to the saving, and it is applied only after the workload's owner explicitly accepts it. A lower bill alone is never sufficient grounds for merging such a change.